An internal developer portal at a publishing house shows which add-on abilities teams can give Claude. The list lives in a hand-edited spreadsheet, and it goes stale whenever someone uploads something new.

The Claude API can supply that inventory directly. The add-ons are Agent Skills, folders of instructions, scripts and resources. In the Python SDK, `client.skills.list()` returns every Skill available to the workspace, covering both Anthropic's pre-built Skills and custom ones. Each entry has an `id`, a `display_name` and a `source.type`. The `source` parameter filters by skill type, so passing `source="custom"` returns only custom Skills:

```python
client = anthropic.Anthropic()

for skill in client.skills.list():
    print(f"{skill.id}: {skill.display_name} (source: {skill.source.type})")

custom_skills = client.skills.list(source="custom")
```

The portal can use the first call for its full catalog and the second for a page of team uploads.